# Questions and answers: the `audit.jsonl` session audit log in Claude Desktop on 3P

**Which sessions produce it?** Claude Desktop on third-party (3P) writes `audit.jsonl` while a session in the Claude tab runs on the device. The file is in the session's working directory, under `local-agent-mode-sessions/` in the application-data directory. Code sessions produce no such file.

**What is recorded?** The app appends the complete text of the user's prompts, Claude's responses, and tool inputs and results, for example the text of a file that Claude reads or writes. Any thinking text that Claude returns, permission decisions, and session details such as the model and token usage are recorded as well.

**Is it encrypted or uploaded?** Neither. The file is protected at rest only as far as the device's full-disk encryption protects it, and the app doesn't send it off the device.

**Can an administrator disable or trim it?** No configuration key does either, and `otlpContentCapture` is no exception.

**Are entries signed?** Only when the app has a signing key for the session, held in `.audit-key` beside the log. Each entry then carries a keyed hash (HMAC) linked to the signed entries before it. Without a key, entries are unsigned. The app never checks the hashes, and they can't show that entries were removed from the end of the file.

**How long does it last?** As long as its session, because the app deletes the two together. By default a session stays until the user deletes it. For an audit trail that is retained, use the OpenTelemetry export to your own collector.